**Q: I keep seeing `renderVideo` with a string of numbers after it in Zoom Video SDK examples. What do they mean, and how do I show my own camera?**

In the custom video guide of the partner-built Zoom plugin for Claude, the arguments are the target element, the user ID, width, height, x offset, y offset and quality, with quality ranging from 1 to 4. For your own video, the guide starts the camera first and then renders it, taking your ID from the session info:

```javascript
const stream = client.getMediaStream();
await stream.startVideo();
await stream.renderVideo(
  document.querySelector('#my-video'),
  client.getSessionInfo().userId,
  1280, 720,  // width, height
  0, 0,       // x, y offset
  3           // quality (1-4)
);
```

That draws the local user at 1280x720, at offset 0,0, with quality 3. Here `client` is the Zoom Video SDK client that has already joined the session.